An operations engineer's agency lets staff carry their Claude history between computers in a zip file, using **Export and import between computers** in Claude Desktop on Claude for Government. She wants to see how often that happens, but the Claude for Government service keeps no record of exports or imports.

The agency's own OpenTelemetry collector can show it. When **Telemetry endpoint** on the Config page is set to that collector, it receives this log record for each saved export and each finished import:

```
custom3p_device_transfer_completed
```

Each record includes the user, the direction of the transfer, and the number of sessions. If transfers are occurring and no records arrive, she should check **Application event level (Claude Desktop)**. While that setting is **Off**, the collector receives none of these records.